**The signal that batch results are ready**

Results for a batch of product descriptions sent through the Claude Message Batches API become ready only once the last request in the batch is done. Until that moment the batch reports the value `in_progress`, which is also the value it carries at creation. When all requests have finished, the value turns into `ended`. Both values appear in one field on the Message Batch object, `processing_status`, and code should read that field before trying to collect output.